A data-cleaning agent for a survey company runs dozens of file operations and shell commands per job. Approving each one by hand is tedious, but the developer doesn't want dangerous commands to go through unchecked. Claude Managed Agents handles this with a permission policy of type `auto`, set in the `default_config` of the prebuilt toolset:

```yaml
type: agent_toolset_20260401
default_config:
  permission_policy: {type: auto}
configs:
  - {name: web_fetch, enabled: false}
  - {name: web_search, enabled: false}
```

With `auto`, the server sorts tool calls three ways. It runs the calls it judges safe, denies the high-risk ones, and pauses a call it cannot judge. This is the recommended setting for the toolset's default. If the survey company wants a person to review one particular tool before it runs, that tool gets the `always_ask` policy instead.